**Q: I figured every Anthropic SDK ships the worker class for Managed Agents self-hosted sandboxes, but I can't find `EnvironmentWorker` in the Ruby one. Am I looking in the wrong place?**

It isn't there to find. `EnvironmentWorker`, the SDK worker for Claude Managed Agents (beta) self-hosted sandboxes, is included in just three SDKs: Python, TypeScript and Go.

In those languages, you serve custom tools (tools your own code runs) by passing them to the worker together with the built-in toolset. The hook for this is the worker's `tools` factory, named `ToolsFunc` in Go. As a Python argument, with a custom tool called `get_order_status`, it looks like this:

```python
tools=lambda env: [*beta_agent_toolset_20260401(env), get_order_status]
```

That list holds the built-in toolset followed by your tool.